**Q: I figured Zoom's chatbot-nodejs-quickstart gets its bot token by putting the client ID and secret in the POST body. Is that how it works?**

Not quite: the credentials travel in a header. In the token pattern that the Zoom plugin's Team Chat samples reference shows, the quickstart joins them as `CLIENT_ID:CLIENT_SECRET`, base64-encodes that string, and sends it as `Authorization: Basic <credentials>` in a POST to https://zoom.us/oauth/token. The body contains only `grant_type=client_credentials`. The function then parses the JSON response and returns its `access_token` field.

```javascript
async function getChatbotToken() {
  const credentials = Buffer.from(
    `${CLIENT_ID}:${CLIENT_SECRET}`
  ).toString('base64');
  
  const response = await fetch('https://zoom.us/oauth/token', {
    method: 'POST',
    headers: { 'Authorization': `Basic ${credentials}` },
    body: 'grant_type=client_credentials'
  });
  
  return (await response.json()).access_token;
}
```